**Sales team or account representative?**

An organization running Claude through Claude Models on Google Cloud (Anthropic managed) or Claude Platform on AWS takes this request to its Anthropic account representative. One that uses the Claude API reaches out to Anthropic's sales team. In both cases the goal is an arrangement in which prompts and responses aren't stored at rest after the response returns, apart from legal compliance or misuse needs. That arrangement is legacy zero data retention (Legacy ZDR).